**Silly question, but can I put emoji into a Claude Code prompt from the keyboard, the way chat apps let you type a name between colons?**

Yes, the Claude Code prompt supports emoji shortcodes, meaning an emoji's name wrapped in colons in the form `:name:`. There are two ways to use them.

If you know the exact name, type the full shortcode, including the closing colon, and Claude Code inserts the emoji. If you remember only part of it, type `:` followed by two or more characters and suggestions appear. Two characters is the threshold, so keep typing past the first letter when you want to see the list.